**`anthropic.session.turn` parenting in multi-agent sessions**

In a multi-agent Claude Managed Agents session, where each subagent has its own thread, `anthropic.session.turn` spans follow two extra parenting rules. A turn on another thread nests beneath the turn that called it. A turn that starts because another thread replied has no parent request, so it becomes the start of a new trace. To locate that separate trace, search by `anthropic.session.id`, which the session's spans share. These spans come from the Claude API through a telemetry destination, and API tracing is in beta.